**Q: A colleague told me to open the Code tab to get to Projects, but I don't have a Code tab. I'm on an Enterprise Standard seat. Am I locked out?**

No, you reach Projects by another route. Enterprise Standard and Chat seats don't include Claude Code, which is why the Code tab isn't available to you. Go to claude.ai and select **Projects** in the sidebar.

Your colleague's directions fit seats that do include Claude Code, where the **Projects** item appears in the sidebar at claude.ai/code or in the Code tab of the desktop app. Projects, the feature where Claude coordinates a stream of related work in one conversation and starts a thread for each task, is in public beta.